Half the developers on a game studio's tools team say their current language is "known to be painful," and the technical director wants proof from their own code. The codebase is also far too large for anyone to read end to end.

The feasibility prompt in Anthropic's Claude Code Migration Kit (`prompts/00-feasibility.md`) addresses both concerns. Its analysis starts with the case for leaving the current language, built from "pain instances in this code, not the language's reputation." Every claim in the report must carry a file path or a count that Claude actually gathered, and everything else is labeled an assumption, so the director can tell findings from guesses.

When the codebase is too big to read fully, the prompt tells Claude to sample it and say what it skipped.